**Q: First time using the Files API from Python, and I'm unsure what the `file` argument should look like. Just a path string?**

The documented form in the Python SDK is a three-item tuple: the filename, a file handle opened in binary mode, and the MIME type. With `client` as your SDK client, a PDF upload looks like this:

```python
uploaded = client.files.upload(
    file=("document.pdf", open("/path/to/document.pdf", "rb"), "application/pdf"),
)
file_id = uploaded.id
print(file_id)
```

The path goes to `open`, and `"rb"` makes the handle binary. The call returns a file object, and `uploaded.id` holds the file's unique ID. Pass that value as `file_id` in later Messages requests to Claude, so that the PDF doesn't have to be uploaded again.